Priya wrote a Claude Code plugin for her game studio, and it works for everyone except one artist. On that machine the plugin's path contains a space, and the error shows the path stopping at that space.

The cause is in the plugin's hook, a command Claude Code runs on an event. Its shell-form command uses the `${CLAUDE_PLUGIN_ROOT}` variable without quotes. Priya can wrap the variable in double quotes, as `"${CLAUDE_PLUGIN_ROOT}"`, or switch the hook to exec form. To locate the unquoted variable, she validates the plugin's directory in her shell and looks for the quoting warning:

```shell
claude plugin validate <plugin-directory>
```

The same fix applies whether the truncated path appears under a `hook failed` notice or in the message of a hook that blocked a tool call or prompt.